**The None network access level and SessionStart hooks**

**None** is one of the network access levels that a Claude Code cloud environment can use. It conflicts with SessionStart hooks that install dependencies, because commands such as `npm install` and `pip install -r requirements.txt` have to reach package registries. In an environment set to **None**, these hooks fail. By contrast, **Limited** access with the **Allow package managers** checkbox checked, the configuration of a new environment, lets sessions reach registries such as registry.npmjs.org and pypi.org.